A homework helper on Claude Haiku 4.5 uses thinking with a calculator tool. Cache reads look healthy while tool results flow, then drop as soon as the student types a follow-up question.

This matches how Claude API prompt caching treats thinking blocks (Claude's reasoning in earlier assistant turns) on certain models. Thinking is preserved by default on Claude Opus 4.5 and later Opus models, Claude Sonnet 4.6 and later Sonnet models, Claude Haiku 5.5, and every Claude Fable and Claude Mythos model. Claude Haiku 4.5 falls outside that group.

On models outside it, user content that isn't a tool result invalidates the cache and strips all previous thinking blocks from context. Messages following those blocks are removed from the cache, while the tools and system caches stay valid. User turns holding only tool results keep the cache valid. Moving to Claude Haiku 5.5 would preserve thinking across typed follow-ups.